`zoomTokenMiddleware` handles token refresh in the SaaS OAuth guide of the partner-built Zoom plugin (Anthropic's knowledge-work-plugins repository). It loads the session's user and checks `token_expiry`. For an expired token, it refreshes with the stored refresh token, saves the new tokens and sets `req.zoomToken` to the new access token. Otherwise it decrypts the stored access token into `req.zoomToken`.

```javascript
const zoomTokenMiddleware = async (req, res, next) => {
  const user = await db.users.findByPk(req.session.userId);
  
  if (isTokenExpired(user.token_expiry)) {
    const newTokens = await refreshToken(user.zoom_refresh_token);
    await updateUserTokens(user.id, newTokens);
    req.zoomToken = newTokens.access_token;
  } else {
    req.zoomToken = decrypt(user.zoom_access_token);
  }
  
  next();
};
```